Imagine a service built on Claude Fable 5 in which some requests meet a classifier refusal. The developer wants such a request to be tried again, this time on another Claude model instead of `claude-fable-5`, the model's Claude API ID. Claude Platform has a parameter for handling classifier refusals through this kind of retry, and the name to look for is `fallbacks`.